Changing the order of messages waiting in a Code tab queue became possible on 2026-07-02, with Claude Desktop v1.18286.0: the user dragged a queued message to a new position, a feature called drag-to-reorder. Messages with images in them also gained support in that release for a Code tab action that began to work with them, namely Steer.